**Q: The PubMed plugin for Claude bundles several connectors, right? I assumed one for each kind of literature search.**

No, it bundles only one. Under "What's included," the Claude marketplace listing for the PubMed plugin shows "Connectors (1)," and that one connector is named PubMed. It connects to the host pubmed.mcp.claude.com, and the listing offers a "Connect PubMed" link for it.

That single connector fits how the marketplace describes the plugin: a "PubMed MCP server for searching biomedical literature and research articles." Anyone checking which address the plugin reaches should look for pubmed.mcp.claude.com, the only host that the listing names for it.